When an item sells nothing because the shelf was empty, the demand was suppressed, not absent, and counting that stretch as zero skews every later calculation. A second error arises when an order quantity ignores units that are already on their way. Both mistakes are prohibited in the "What not to do" rules of inventory-planner, a skill in Anthropic's small-business plugin: out-of-stock periods are not read as zero demand, and inbound stock is always subtracted before a reorder is sized.